A spreadsheet-formula helper has a config table: small reasoning allowance for quick fixes, large allowance for full-workbook audits. Its maintainer starts writing a function to convert each token count into the equivalent setting on Claude Sonnet 5.6.

Such a function has no formula to rest on. Claude Sonnet 5.6 rejects `budget_tokens` with a 400 error and uses adaptive thinking, steered by `output_config.effort`. The levels are `low`, `medium`, `high`, `xhigh` and `max`, and there is no fixed mapping from a budget to any of them.

The level has to come from testing. Begin at `medium` and compare two or three levels in total. The maintainer could, for example, run sample quick fixes at `medium` and `low`, run sample audits at `medium` and `high`, and record the chosen level name in the table.